Nothing moves downstream until a lawyer has reviewed and approved what the agent produced. That is the human-in-the-loop arrangement Anthropic describes for the practice-area roles in its Claude for the legal industry guide, including Privacy Legal and Corporate Legal. Lawyers remain part of the workflow while any of these roles runs as a plugin for desktop use, either in the Microsoft 365 add-ins or in Claude Cowork.